The runtime phase of the Zoom plugin's Pattern 4 (REST API + RTMS, for bot-based real-time media) runs in four steps. Step 1 calls `GET /meetings/{meetingId}` for meeting details. Step 2 waits for the `meeting.rtms_started` webhook. Step 3 connects to the RTMS WebSocket and subscribes to media such as audio, video, transcript and chat. Step 4 receives audio chunks, video frames and transcripts in real time, along with events such as participant joined/left and speaking status. The plugin's guide "Retrieve Meeting Details and Subscribe to Events" lays out this sequence.